A prompt-injected agent is limited by which hosts it can contact. For a Python Claude Agent SDK agent deployed on Kubernetes, the Claude Cookbook recipe "Hosting your agent" narrows the reachable destinations to one, api.anthropic.com, and cuts off all others. The recipe's Kubernetes tier (tier 3) achieves this by pairing an allowlisting proxy with a NetworkPolicy, an arrangement it names egress lockdown.